The `policy-monitor` skill in the privacy-legal plugin of Anthropic's claude-for-legal repository monitors internal practice drift: cases where what a team does has moved away from what its privacy policy says. It does not watch for external legal changes and will not catch a change in regulation. That job belongs to a separate skill, `reg-gap-analysis`, so a `policy-monitor` run speaks only to whether the policy matches the team's own practice.